**Q: We reach the console of our self-hosted Claude Managed Agents server at `https://agents.example.com:8443/admin`. Is that whole thing a valid `console.url`, port included?**

The port is fine, but `/admin` has to go. `console.url` holds three parts only: the scheme, the host and the port. For your address, that means `https://agents.example.com:8443`.

Two server log messages cover this setting. If anything follows the host and port, you get `console.url carries a path`, and the fix is to cut the value back to those three parts. If the address isn't `https`, you get `console.url is not an https URL`, which you clear by giving an `https` address.

Restart the server after either correction. Risk detection emails have no link to the console when `console.url` isn't set.